The head of security at a mid-sized logistics company wanted to know whether her analysts could try Anthropic's Claude Mythos 5 model in their defensive work, and whether the company's subscription was the right kind. Her company was on a Claude Enterprise plan.

That plan was the condition that mattered. On August 21, 2026, Anthropic announced that Claude Mythos 5 was available in Claude Security, an Anthropic product for security teams. The announcement named the eligible users as security teams on Claude Enterprise plans, so her analysts qualified. The place to use the model was Claude Security itself.

She also had to tell her team the release stage. Anthropic offered Claude Mythos 5 in Claude Security as a public beta, and labeled its changelog entry "Beta", under the Security department and the Enterprise account type.